Reasoning that Claude produced before a tool call gets sent again on later requests of the same assistant turn, where the Claude API bills it as input. That repeated content can be cached: the thinking blocks go into the cache together with the tool results that follow them. The mechanism is prompt caching. To keep cache hits across a tool loop, hold the `thinking` setting steady until Claude gives its full response. A mid-turn change produces no error, but cached messages miss and that request is served with thinking off.